`text_delta` is the `type` of the `delta` object that holds generated text in a Claude API stream of Server-Sent Events (SSE). It travels inside a `content_block_delta` event, whose `index` identifies the content block, and the characters are in `delta.text`. A later `content_block_stop` event bearing that same `index` closes the block.

```
event: content_block_delta
data: {"type":"content_block_delta","index":0,"delta":{"type":"text_delta","text":"Hello"}}

event: content_block_stop
data: {"type":"content_block_stop","index":0}
```